# Decision guide: keep or clear "Block requests that mint new credentials" in Claude Tag

When an admin connects a Google Cloud identity in Claude Tag, the dialog shows **Block requests that mint new credentials**, already selected. The setting controls Agent Proxy, the component that exchanges Claude's identity token and attaches Google credentials to its requests.

**What the selected checkbox does**

- Agent Proxy refuses calls to Google endpoints that it recognizes as creating keys, tokens, or other credentials, including calls that IAM would permit.
- A list of services that deal in credentials is refused entirely.
- gRPC calls are refused.

**What it leaves uncovered**

- The block is best effort. Some calls that create or read keys, passwords, or tokens may get through, so least-privilege IAM is still required.
- Outside the refused services, tool calls to Google's Model Context Protocol (MCP) endpoints aren't checked.

**Choosing**

| Situation | Choice |
| :- | :- |
| Claude needs none of the refused services | Leave the checkbox selected and keep IAM grants narrow. |
| Claude uses client libraries such as Spanner, Bigtable, Firestore, or Pub/Sub | Leave it selected, and tell Claude in the custom instructions to use the library's REST transport. |
| Claude needs one of the refused services | Clear the checkbox and rely on IAM grants alone. |
| Claude acts as a service account | No change is needed for that reason. |

The last row can look surprising, since acting as a service account involves obtaining a credential. That step belongs to the token exchange, which happens inside Agent Proxy. Neither this checkbox nor the connection's allowed hosts affect the exchange, so a connection that names a service account works with the block in place.